A brewery chain's developer worries that a routine Argo CD sync might disturb the certificates behind the link between Claude Enterprise and a keg-tracking MCP server. The team created the certificate authority (CA) itself.

This is an MCP tunnel using the **Your own CA** option, and the value that matters is `setup.skip`. Values go under `helm.valuesObject` in the Application's `source` block. The first sync must not skip the setup component, so reused values containing `setup.skip: true` are switched to `false` for it. After that sync, the developer sets `true` and syncs again:

```yaml
source:
  helm:
    valuesObject:
      certificates:
        caSecret: tunnel-ca
      setup:
        skip: true
```

The excerpt omits the other fields. Without `setup.skip: true`, later setup runs on Argo CD can hand running pods a certificate that the tunnel doesn't trust. Work continues once the pods are Ready.